"Proposal" is the status that the `/claude-api latency-optimize` workflow gives to any edit that shortens or cleans a Claude API prompt. The edit keeps that status until two results exist for the workload in question: the project's eval shows that quality held, and a measurement shows that the wait fell. Prompt edits get no exemption from this rule, which covers caching, streaming and limits too. Where a project has no eval, timings are labeled "quality not checked".